Three questions come up when an agent in a Claude Managed Agents (beta) multiagent session pauses for input from your client. Which thread paused? `session_thread_id` answers with an ID such as `sthr_01DEF...`. Which subagent runs there? `agent_name` gives a name such as `code-reviewer`. Which calls are open? They are listed in the `event_ids` of this `stop_reason`:

```json
{"type": "requires_action", "event_ids": ["sevt_01XYZ..."]}
```

All three answers arrive together in one event, whose type is `session.thread_status_idle`.